**Shared browser use lineup: Claude API, Google Cloud and Foundry**

The browser use tool (`browser_toolset_20260801`) has an identical Messages API model list on four platforms:

- Claude API
- Claude Models on Google Cloud (Anthropic managed)
- Claude Models on Google Cloud (Google managed)
- Microsoft Foundry (hosted on Anthropic)

The supported models there are Claude Opus 4.8, Opus 5, Opus 5.5 and Opus 5.6; Claude Sonnet 5, Sonnet 5.5 and Sonnet 5.6; Claude Haiku 5.5; Claude Fable 5, Fable 5.1 and Fable 5.2; and Claude Mythos 5, Mythos 5.1 and Mythos 5.2.